**I'm new to all this and trying to compare Claude plans. How much API credit does Ultra come with each month?**

Claude's Ultra plan includes $200 a month in API credit. That credit applies to the Claude Platform, where you can run apps and agents that you build yourself, and using it doesn't require adding a payment method. Ultra's $200 is twice the $100 a month that comes with the Max plan. Anthropic announced these monthly credits on October 7, 2026. An Ultra subscriber claims them by going to Settings > Billing and linking a Claude Console organization.